No record of the attempt? When a Workload Identity Federation exchange on Claude Platform fails and the Claude Console's authentication history shows nothing for it, look at the HTTP status. Status `400` (`invalid_request_error`) explains the gap: such requests are turned away before the rule's organization is confirmed, so they go unrecorded. Status `401` points elsewhere. The usual explanation, though not a guaranteed one, is a rule ID unknown to Anthropic, so check the `federation_rule_id` value.